**I send Claude the same long instructions on every call. Is there a way to stop paying full price and waiting for it to process them each time?**

Yes, use prompt caching. It is an optimization feature that makes requests to Claude cheaper and faster when you send the same content repeatedly. You mark the content for caching, and the initial request processes it once and writes the result to the cache. Follow-up requests that include exactly the same content read from the cache and skip the processing step.

The match has to be exact. If your instructions differ by even one character between calls, the cached entry is invalidated and the content is processed as new. A cache breakpoint (the point you mark) also writes nothing if the content up to it is under the minimum cacheable length.